# Decision guide: troubleshooting MCP tools in a Claude Code plugin

A Claude Code plugin can use tools supplied by a Model Context Protocol (MCP) server. When those tools misbehave, the mcp-integration guide in Anthropic's plugin-dev toolkit (`tool-usage.md` in `anthropics/claude-plugins-official`) sorts the trouble into three symptoms, each with four checks.

## Are the tools missing?

If the tools are not available at all, work through these items:

- Confirm that the MCP server is configured correctly.
- Run `/mcp` to see whether the server is connected.
- Compare tool names character by character. They must match exactly, and they are case-sensitive.
- Restart Claude Code after any configuration change.

Plugin tool names follow this format:

```
mcp__plugin_<plugin-name>_<server-name>__<tool-name>
```

## Are the calls failing?

When tool calls fail, the guide turns to credentials and inputs:

- Make sure authentication is valid.
- Check the parameters against the tool schema, which `/mcp` displays.
- Confirm that all required parameters are provided.
- Read the `claude --debug` logs.

## Is performance the problem?

For performance issues, four questions apply:

- Are queries batched instead of sent as individual calls?
- Are results cached when that is appropriate?
- Is the command free of unnecessary tool calls?
- Do calls run in parallel when possible?

## Quick routing

| Symptom | Areas to inspect |
|---|---|
| Tools not available | Server configuration, connection, exact names, restart |
| Tool calls failing | Authentication, schema match, required parameters, debug logs |
| Performance issues | Batching, caching, unneeded calls, parallelism |